**Download CSV** is the export control on the **Breakdown** tab (beta) of **Analytics** in the Claude government organization admin portal. Clicking it saves the tab's table as a CSV file, up to 50,000 rows. It is separate from the **Download** menu, which saves usage and credit figures outside the **Breakdown** tab.